**No room left in the context window and no token**

When Claude's context window has filled up and the turn stopped without a token you can use, trim the conversation and begin the turn anew. Developers working on a message thread have one more thing to decide. Merely appending a `user` message needs no new create request, but any other recovery does, and it must contain the whole conversation. That is also the fallback if appending the message fails with `thread_not_found`. These are the tokenless recovery rules of the Resumable Messages beta.